While debugging a code review bot for a game modding community, an engineer compares a retry's response with her prediction. The repository had never been sent to the second Claude model, yet the response shows few cache writes and many cache reads. She suspects that nothing was cached and plans an extra request to warm the cache.

That request is unnecessary. The bot uses fallback credit, the Claude Platform beta (`fallback-credit-2026-07-01`) that discounts a retry on another model after a refusal. The credit appears by moving tokens between two fields of the retry's `usage` object: `cache_creation_input_tokens` drops, and `cache_read_input_tokens` rises by exactly the same number. Only the bill is affected. The fallback model's cache is still written, and the next turn on that model can read it.